If a knowledge base assistant displays the passage behind each of Claude's statements, will that still be supported when Claude is accessed through Microsoft's platform? It will. The passage references are Claude citations, a Messages API feature offered on all models, and Microsoft Foundry is among the platforms where they are available. Foundry's listing matches the one for Anthropic's own Claude API in the API offered, the status and the models covered.